Keiko manages a product launch in which the people track jobs in a spreadsheet, the AI agent's tasks live in a separate list, and drafts are scattered across private chats. Every Friday she reconciles the versions by hand. Last week a pricing decision slipped through without anyone weighing in.

Claude Academy's course "Building Effective Human-Agent Teams" describes a simpler arrangement for teams of people and agents: one roster, one set of artifacts, and one working space, with human judgment on the most important decisions.

For Keiko, the roster is a single list of jobs covering her colleagues and the agent alike. The artifacts, such as the launch plan and drafts, exist as one shared set, and everyone works in the same space. Pricing is among her most important decisions, so a person's judgment is applied to it.